Engineering leaders who find that AI is changing their jobs, including how they plan roadmaps and how they reach decisions, are the people one claude.com webinar series was designed for. That series is the Guest Lecture Series: Leadership in Engineering, and its intended attendees are those who lead engineering work through this shift in their roles.